**Rigid graders and lenient graders**

Rigidity and leniency are the two opposite ways an eval grader goes wrong. Rigidity is the usual risk for exact-match and substring graders, which reject correct answers over form; the remedy is to normalise both the output and the expected answer, or to accept a small set of equivalent forms. Leniency is the risk for test-based graders, whose tests may let wrong answers through. To expose it, write an answer that looks plausible but is deliberately wrong and confirm that the grader fails it.